Before an agent loop built on the Claude Messages API executes the tool calls in a response, it should rule out one uncommon case: output that fails to conform to the developer's schema. A response in that state is meant to be discarded, and its tool calls are left unexecuted. No error is raised for it, because the request itself was processed. The loop detects the case by finding `"schema_enforcement_failed"` in the response's `stop_reason` field.